An infrastructure engineer runs her company's own machines for Claude Code work and wants to see which sessions used which group of them. Her draft report labels every blank value as "not ours".

That label is unsafe. In the Compliance API feed (`GET /v1/compliance/activities`), three activities carry `runner_pool_id`: `ccr_session_created`, `ccr_session_updated` and `ccr_session_deleted`. The field, with values like "ccpool_01HX...", names the self-hosted runner pool that the Claude Code session was on when it was created, updated or deleted.

A null value has three possible causes. The session was not on a self-hosted runner pool, its pool is not known, or the event was recorded before the field was introduced. Null therefore does not prove that a session ran outside her pools. She should group by non-null `runner_pool_id` and label the remainder "no pool recorded".